**Archiving with AWS credentials**

Hamza is a cloud administrator whose company reaches Claude through Claude Platform on AWS. A ticket asks him to archive an unused store of agent credentials. The snippet a coworker sent points at `api.anthropic.com` with a bearer token, but Hamza works with AWS access keys.

The store is a vault, and the beta Archive a Vault endpoint has its own form on Claude Platform on AWS. The POST goes to a regional host and is signed with curl's `--aws-sigv4` and `--user` options:

```bash
curl https://aws-external-anthropic.$AWS_REGION.api.aws/v1/vaults/$VAULT_ID/archive \
    -X POST \
    -H 'anthropic-version: 2026-10-21' \
    -H 'anthropic-beta: managed-agents-2026-04-01' \
    --aws-sigv4 "aws:amz:$AWS_REGION:aws-external-anthropic" \
    --user "$AWS_ACCESS_KEY_ID:$AWS_SECRET_ACCESS_KEY" \
    -H "x-amz-security-token: $AWS_SESSION_TOKEN" \
    -H "anthropic-workspace-id: $ANTHROPIC_AWS_WORKSPACE_ID"
```

The region appears twice, in the hostname and in the signing string. The example also passes the session token in `x-amz-security-token` and the workspace in `anthropic-workspace-id`, alongside the version and beta headers.